# Questions and answers: nested data in the Archive Session response

These answers describe the example session object returned by the Archive Session endpoint of Managed Agents, a beta of the Claude API.

**Where are mounted files and repositories listed?**
They are in `resources`, where each ID begins with `sesrsc_`. An entry of type `file` gives `file_id` and `mount_path`. An entry of type `github_repository` gives `url`, `mount_path` and `checkout`, for instance `{"name": "main", "type": "branch"}`.

**How can I tell skill types apart?**
Read `type` on each item of `agent.skills`. The example has an `anthropic` skill, `xlsx`, and a `custom` skill whose `skill_id` starts with `skill_`. Both items also carry a `version`.

**Which permission policy does the example toolset have?**
The `agent_toolset_20260401` entry in `agent.tools` has `always_ask` as the type of `default_config.permission_policy`. That `default_config` also sets `enabled` to `true`, and a `configs` array sits next to it.

**Where are tokens, cost and server tool calls reported?**
All are in `usage`. Token counts are `input_tokens`, `output_tokens`, `cache_read_input_tokens` and, under `cache_creation`, `ephemeral_1h_input_tokens` and `ephemeral_5m_input_tokens`. `list_cost` pairs a string `amount` with a `currency`. `server_tool_use` counts `web_fetch_requests` and `web_search_requests`. `usage` also has `active_seconds`.

**What does `stats` contain?**
It contains `active_seconds` and `duration_seconds`.

**How do I see an evaluation verdict?**
Look at `result`, such as `satisfied`, on an `outcome_evaluation` entry in `outcome_evaluations`. Each entry also has `outcome_id` (prefix `outc_`), `description`, `explanation`, `iteration` and `completed_at`.